A real estate brokerage wants Claude to search its listings MCP server, and the engineer has asked the claude.ai Owner for "an ID and a domain". The Owner hasn't created anything yet and was going to type a throwaway name and fix it afterward.

These values come from an MCP tunnel in Claude Enterprise. Once the organization has access to MCP tunnels, the Owner goes to **Organization settings > Tunnels** (https://claude.ai/admin-settings/tunnels) and clicks **Create tunnel**. The name entered there can't be changed later, so a placeholder would stay permanently.

The Owner then copies two values for the engineer:

* **Tunnel ID**, which starts with `tnl_`
* **Domain**, which looks like `abc123.tunnel.anthropic.com`

In a Docker Compose install they go into the `.env` file:

```bash
TUNNEL_ID=tnl_01...
TUNNEL_DOMAIN=abc123.tunnel.anthropic.com
```